**Do I need to learn a whole new integration style for Claude tool use? My background is backend work with typed interfaces and webhooks.**

Most of what you know carries over. Tool use in the Claude API can be integrated the same way as any other typed interface, in three moves: define the schema, handle the callback, and return a result. Under this contract the model behaves less like a text generator and more like a function you call.

One thing does differ from a classical API. The caller on the other side is a language model, and it chooses which function to call based on the conversation. If you expose one function for checking stock and another for checking shipping, Claude picks between them from what the user has said.